The `←` key backgrounds a foreground Claude Code session, so that it keeps running as a row in agent view, the research-preview screen for background sessions. From v2.1.196 a single press was enough, whereas earlier versions required two presses, with a footer hint and a confirm. From v2.1.199, backgrounding with `←` or with `/background` also carried the session's `/color` over to the new row.